**Questions and answers on accuracy in the commercial-legal cold-start interview**

The cold-start-interview skill writes the practice profile for the Commercial Counsel plugin (`commercial-legal`) in Anthropic's claude-for-legal repository. Three of its rules concern keeping that profile true to the user's situation.

*Does an entry in `.mcp.json` count as a working integration?*
It does not. The skill calls such a connector "available" and reserves "connected" for one that is actually responding. Claude may report ✓ only after a simple MCP tool call, like a list or search, returns successfully. The instruction is direct: "Never report ✓ based on configuration alone." The skill warns that mixing up the two conditions destroys trust.

*What happens to a lawyer whose practice matches none of the standard settings?*
The skill names cases such as maritime work, military justice, tribal court, pro bono panels, academic consulting, amicus-only work, public international law and international arbitration. Claude invites that user to explain what they do, for whom, in which jurisdictions and forums, and what the work looks like. The profile is built from that description, and questions that do not apply are skipped or adapted. Template fields are flagged as filled, adapted or left empty. In the skill's view, a sparse but true profile beats one produced by a forced fit.

*Why does the interview ask whether the company is selling or buying?*
On the sales side the company is the vendor and usually uses its own paper. On the purchasing side it is the customer and usually works from the vendor's paper. A user can also answer "both." The skill says the answer changes every playbook position, including liability caps, indemnity direction, approval thresholds, risk appetite, and standard and fallback terms. It also states that the review skills use the matching side's playbook only, so a purchasing contract is never measured against sales-side positions, nor the reverse.